A Claude plugin packages a team workflow into skills that anyone on the team can run. Claude can handle many such workflows from detailed instructions alone, but then the criteria, data sources and output format have to be restated each session, and the output might vary depending on who gives the instructions. With a plugin, a custom skill such as `/monthly-close North America`, `/renewal-score Meridian Health` or `/due-diligence` runs the process with consistent quality, whether a senior rep or a new hire invokes it.